**What do I send customers when they apply to Anthropic for ZDR themselves?**

*We're on Amazon Bedrock. Anthropic told us our end customers apply directly, so the eligibility checklist I drafted seems moot.*

Right, you don't run that check yourself. Send each end customer an enrollment link, then check for approval. On Amazon Bedrock, these customers become eligible for zero data retention (ZDR) only after Anthropic approves them, so a sent link or a pending application isn't enough. More generally, a company told that its end customers apply to Anthropic directly follows the guide "Let end customers apply for zero data retention" instead of the standard process for offering ZDR on Claude.